**Worktree-isolation guard before Claude Code v2.1.217**

The worktree-isolation guard is the Claude Code check that keeps writes and command working directories in worktree-isolated sessions and subagents away from the shared checkout. Before v2.1.217, it compared path spellings without resolving symlinks. As a result, a write routed through a symlink could land in the shared checkout, and path forms that can't be safely resolved weren't blocked. From v2.1.217, the guard resolves symlinks first and blocks the operation when resolution fails.